Someone pasted a Claude API key into the config of a conference scheduling bot months ago, and nobody remembers which project it came from. The current maintainer has been guessing from the environment variable's name.

The response itself has the answer. Claude API responses include an `anthropic-workspace-id` header, whose value identifies the workspace (a section of the organization's API usage) that the request's API key or access token resolved to. The ID starts with `wrkspc_`, and the default workspace gets one too:

```http
anthropic-workspace-id: wrkspc_01JwQvzr7rXLA5AGx3HKfFUJ
```

The header is absent in two cases. One is a credential that doesn't resolve to a workspace, as on Admin API requests. The other is a request that fails before authentication completes, such as a 401 error. If the old key gets a 401, there is no workspace ID to read from that response.